**The last-resort managed source for Claude Code on Windows and WSL**

One managed source gets selected only if no admin document is present at a higher rank and no restrictive key comes from host-supplied parent settings. Windows machines have it available directly. For Claude Code on WSL, two places must set `wslInheritsWindowsSettings`: either the HKLM registry or the Windows managed settings file has to turn it on, and the value in this source has to set it too. That source is the user-writable HKCU registry, ranked fourth.